"Approved" or "declined" is everything an end customer gets back from one of Claude Platform's example offerings, and making a purchase is the action that triggers it. Both the instructions and the output are limited in this product. Claude Platform sorts offerings into promptable and non-promptable by what end customers can do, and those two limits place this one in the non-promptable class. The product described is a fraud check.